One plugin can fail while the rest of your organization's marketplace still syncs to claude.ai, and a `bin/` directory at the plugin's top level is a cause to check. claude.ai refuses such a plugin by default. Uploading it directly to **Plugins & skills** or **Plugins** in **Organization settings** meets the same refusal as syncing it from a repository. You can recognize the case by an error that begins `Plugin contains a top-level bin/ directory`.